Claude Tag, Claude working as a member of a Slack workspace, tracks pending replies in Shahboz Ibragimov's setup on Anthropic's Japan team. When a customer or another team needs to answer first, it sets a reminder for itself to check back on a set day. Once the reminder comes due, it posts where things stand in the same thread. If someone needs a nudge, Claude Tag drafts the message and tags Ibragimov to send it.